**Q: I figured /written-consent only looks at our old consents to copy the formatting. Is that all it does with them?**

That understates it when you have a repository. In Anthropic's corporate-legal plugin (claude-for-legal repository), /written-consent searches your repository of executed written consents at runtime for the closest prior consent. It uses that consent as the substantive starting point, including resolution language already approved for that type of action. The repository can be a folder path, Google Drive folder, SharePoint library or Box folder, and you give its location during the cold-start interview.

Without a centralized repository, you upload 3–5 prior consents, and those serve for format learning. The skill still works, but it has no precedent search until a repository is set up.